Saying nothing about a problem's history gets read as "no recurrence," a claim that goes well beyond what the evidence supports. That reasoning, which the claude-for-manufacturing plugin's nonconformance report (NCR) contract attributes to `absent-is-not-zero.md`, explains why a lack of searchable history is not filed under `first_occurrence`. The `recurrence` field offers a distinct value for it on purpose, `no_searchable_history`.